**Do I need a vector database to give Claude Fable 5 memory between runs?**

*My agent repeats the same mistakes every time I start it. I assumed fixing that means standing up some retrieval infrastructure first.*

You can start much smaller. A memory system for Claude Fable 5 can be as simple as a Markdown file that the model writes notes into. What matters is that it has somewhere to record lessons from a run and can look them up again in later runs, because Claude Fable 5 performs particularly well under that arrangement. Provide the place for notes, then use your prompt to tell the model how to keep them and that it should refer back to them in future work.